**Compliance API and CMEK for Claude for Google Workspace**

Claude for Google Workspace (beta) supports two Enterprise controls for session data. The Compliance API, on Enterprise plans, captures sessions and returns their prompts, responses, tool calls, and edits through the same endpoints and Compliance Access Keys as Claude for Microsoft 365. Customer-managed encryption keys (CMEK) are supported for Enterprise too: conversation data that Anthropic stores is encrypted under the customer's key, and no extra configuration is needed.